**Q: Our team got Claude through Microsoft Foundry. What URL do I post messages to?**

The Microsoft Foundry example for the beta Create a Message endpoint (Messages API) uses this URL:

```
https://$ANTHROPIC_FOUNDRY_RESOURCE.services.ai.azure.com/anthropic/v1/messages
```

Your Foundry resource name is the first part of the hostname, ahead of `.services.ai.azure.com`, and the example reads it from the variable `$ANTHROPIC_FOUNDRY_RESOURCE`. Watch the path if you are adapting code written for the direct Claude API. Foundry uses `/anthropic/v1/messages`, with an `/anthropic` segment that `https://api.anthropic.com/v1/messages` does not have. The model is not part of the Foundry URL and goes in the JSON body.